**Choosing NetworkPolicy enforcement on GKE**

Whatever its mode, a GKE cluster that hosts Claude Managed Agents sandboxes has to enforce NetworkPolicy. A Standard cluster can meet that rule with Calico, but an operator who plans to turn on the optional hostname egress mode of the `cma-sandboxes` chart cannot rely on Calico for it. That mode requires the other enforcement option, the one that Autopilot clusters come with: Dataplane V2.